**Could someone show complete Python wiring between the SPIRE Agent and the Claude API client, with no token file?**

Use py-spiffe's `JwtSource`, which connects to the SPIRE Agent socket at `SPIFFE_ENDPOINT_SOCKET`. Write a function that returns the JWT-SVID (the SPIFFE identity token) as a string, and pass it as `identity_token_provider` to `WorkloadIdentityCredentials`, imported from `anthropic`.

```python
import os
import anthropic
from anthropic import WorkloadIdentityCredentials
from spiffe import JwtSource

jwt_source = JwtSource()


def fetch_jwt_svid() -> str:
    return jwt_source.fetch_svid(audience={"https://api.anthropic.com"}).token


client = anthropic.Anthropic(
    credentials=WorkloadIdentityCredentials(
        identity_token_provider=fetch_jwt_svid,
        federation_rule_id=os.environ["ANTHROPIC_FEDERATION_RULE_ID"],
        organization_id=os.environ["ANTHROPIC_ORGANIZATION_ID"],
        service_account_id=os.environ["ANTHROPIC_SERVICE_ACCOUNT_ID"],
        workspace_id=os.environ.get("ANTHROPIC_WORKSPACE_ID"),
    ),
)
```

Note the braces around the URL: `audience` is a set of strings. The Anthropic Python SDK calls `fetch_jwt_svid` before each token exchange, so spiffe-helper isn't needed.